Every morning Aisha, a data analyst, opens Claude Code in her reporting project and types the same preamble: which dataset is current and which notebooks are in progress. She keeps the text in a note and pastes it in. She wants the setup to happen by itself, though only when she begins anew.

A SessionStart hook covers this. A hook is deterministic code that Claude Code runs at a fixed point, and SessionStart fires at the start of a session to prime the environment. To run it only on fresh starts, she uses the `startup` source.

Her script can print the preamble as plain text and exit 0. SessionStart is one of the few events on which plain standard output is added to Claude's context. It can't serve as a gate, however: SessionStart ignores blocking and carries on regardless.